**Switching channel or campaign context cleanly on iOS**

When an iOS app built on Zoom's contact-center SDK changes its channel or campaign context, it should end the engagement in progress and rebuild the service item. The reason, per the iOS troubleshooting page in the contact-center skill of the partner-built Zoom plugin for Claude, is that an earlier service instance still active while channels are switched produces sessions that are duplicated or stale. The page's heading for this problem is "Duplicate or Stale Channel Sessions".